An operations engineer at a manufacturer hosts a parts-lookup service that has no login at all. Planners using Claude in Excel are still invited to sign in to it through a "Connect" option.

The manufacturer deploys the Claude for M365 add-ins through Microsoft Foundry, and the service is a connector, an MCP server listed in `mcp_servers`. When a server needs no authentication but shows "Connect", the add-in is offering a sign-in that the server can't complete. For a server in `mcp_servers`, the engineer sets this on its entry:

```json
"discover": false
```

He shouldn't judge the result from a planner's open session, because an add-in that is already running can keep showing "Connect" until it reloads. Servers added from the Enterprise Admin Console use a different fix, through their "Headers" and "OAuth" settings.